REVIEW.md of the Anthropic Terraform provider specifies the evidence a state migration needs. A checked-in test must run the migration on state as the base branch writes it. The pull request must show, by a test or by Terraform runs it describes, that such state reaches an empty plan once the configuration is updated, and that a destroy works. It must also say what is left for the user to do, such as the edit to their configuration or a `moved` block, in words that can go in the release notes.